The last chance to retrieve or erase a Claude Platform workspace's files and message batch results comes before the workspace is shut down for good. Once that step is taken, the data still exists, but downloading it and deleting it are both off the table. So when an end customer's user profile is attached to a workspace and you plan to delete the profile, save what you're keeping and delete what must be erased first. The irreversible step that follows is archiving.